**Settle a bet: did Claude 2.1 last longer than Claude 2?**

*My coworker swears 2.1 got extra months since it was the newer point release, and that Sonnet 3 went later still.*

Your coworker loses on both counts. One announcement, on January 21, 2025, covered Claude 2 (`claude-2.0`), Claude 2.1 (`claude-2.1`) and Claude Sonnet 3 (`claude-3-sonnet-20240229`). Anthropic retired the three on the same day, July 21, 2025, six months after that notice. Retirement means that a model is no longer available and requests to it fail. The shared date holds for Anthropic-operated platforms such as the Claude API; partner-operated platforms run their own schedules. The models differ only in what replaces them: `claude-opus-4-8` for the two Claude 2 IDs and `claude-sonnet-5-5` for Claude Sonnet 3.